**First Python SDK release with citations**

A Python project that uses citations with the Claude API depends on support that the Anthropic Python SDK gained on 2025-01-23. Earlier releases, such as 0.44.0 from 2025-01-21 and 0.43.0 from 2025-01-14, predate that addition. The release that introduced citations to the SDK was version 0.45.0.